**Q: Odd one: identical computer use config, but Claude Sonnet 5 shows a few dozen more input tokens than the other model I tested. Did I break something?**

Nothing is broken. Claude Sonnet 5 has a slightly higher default toolset overhead than the other supported models. Declaring `computer_toolset_20260801` with its default members adds about 4,590 input tokens on Claude Sonnet 5 and about 4,520 on the others, a gap of roughly 70.

The browser use tool shows the same pattern: `browser_toolset_20260801` with default members adds about 6,670 input tokens on Claude Sonnet 5 and about 6,610 on the other supported models. All four figures include the member tool definitions and the tool use system prompt.